The Warp team holds that, for self-improving agent skills, feedback quality matters more than volume, though volume helps. A small amount of detailed, domain-specific feedback from a senior engineer can be worth more than lots of cursory feedback, because a binary thumbs up or down doesn't say why. Warp founder Zach Lloyd adds a qualification: "That said, the bigger the corpus of quality signal, the better."